An agent's write to a memory can be traced to the exact tool call that made it. In a response from the Claude API's beta List Memory Versions endpoint on Amazon Bedrock, the author field `created_by` carries three IDs for such a write: an `sevt_...` value in `tool_use_id` for the `agent.tool_use` event, an `sthr_...` value in `session_thread_id` for the thread, and a `sesn_...` value in `session_id` for the session. An author object with these three fields is labeled `type: "session_actor"`.